Files do not all have to be mounted at the moment a Managed Agents session is created; an open session can take another one afterwards. In Java, with the Anthropic SDK's beta namespace, describe the uploaded file by its ID, nest that description inside `ResourceAddParams` (package `com.anthropic.models.beta.sessions.resources`), and send both it and the session ID to `client.beta().sessions().resources().add`.

```java
var extraFile = BetaManagedAgentsFileResourceParams.builder()
    .fileId(file.id())
    .build();

var resource = client.beta().sessions().resources().add(session.id(), ResourceAddParams.builder()
    .betaManagedAgentsFileResourceParams(extraFile)
    .build());
```